**Linked billing depends on how Anthropic bills you**

Linked billing, a Claude Platform beta, lets your app's Claude API requests be billed to customers' Claude organizations. It works only if Anthropic bills your own organization directly. Otherwise Anthropic can't bill customers on your behalf, and the Claude API returns `403 permission_error` with no error code. The fix is to bill customers from an organization that pays Anthropic directly.